**`docker compose stop cma-server`, then the delete**

`docker compose stop cma-server` is the first of two commands that replace the worker token signing key of self-hosted Claude Managed Agents on Docker Compose. During an upgrade, run them from the old Compose directory, and use the service name `cma-onprem` on 0.15.0 or earlier.

```bash
docker compose stop cma-server
echo "DELETE FROM store_config WHERE key = 'worker_token_key';" \
 | docker compose exec -T postgres sh -c 'psql -U "$POSTGRES_USER" -d "$POSTGRES_DB"'
```

If the upgrade is already done, stop running work first, stay in the running stack's directory throughout, and start the new release again afterward.